**Remote search MCP in Claude Desktop on 3P**

Remote search MCP is a web search option in Claude Desktop on third-party (3P) that connects a search MCP server as a remote entry in `managedMcpServers`. The server can be one you host, or Amazon Bedrock AgentCore Gateway with its Web Search target enabled and JWT authentication configured through your identity provider. Where the server is hosted determines whether search stays inside your boundary. AgentCore is available in commercial AWS regions.